Claude 3.5 Sonnet reached 49% on the SWE-bench Verified benchmark in late 2024, a score that was then state of the art. It did so with only a bash tool and a text editor tool for viewing, creating and editing files. Anthropic cited the result in its April 2026 agent harness article when suggesting that teams build applications with tools Claude understands well. The article noted that bash wasn't designed for building agents, but is a tool that Claude knows how to use and gets better at using over time.